**Q: What engine sits underneath Motley, and is it open source?**

Motley is built on SLayer, which is Motley's own open-source semantic engine. Motley AI is the plugin in the Claude marketplace that gives Claude a governed semantic layer over a connected business database. That layer consists of shared metric definitions, dimensions and table relationships, and users query their business data through it. The plugin's listing applies the open-source description to SLayer, the engine, and separately states that using the plugin requires a Motley account.